Amara dispatches road crews and uses Claude Desktop to file work orders in her agency's ticketing tool. Claude asks her permission on every work order, and she cannot find a way to approve it for good. The permission control will not change, and hovering over it shows **Permission set by your admin**.

This is the expected behavior of a Claude for Government connector, the link between Claude and the ticketing tool's MCP server. Her administrator switched that tool on under the connector's **Tool policy**. On Claude Desktop, a switched-on tool is available but needs approval each time Claude uses it, members are not offered a lasting approval, and the control is locked. The exception is a tool with the **Widget tool** badge, which when switched on is treated as unlisted. Only an administrator removing the tool's row takes the rule off.